**Q: My Claude connector listing needs a request header carrying an API key. Can one key serve everybody, and does Anthropic supply it?**

One value can serve everybody, but you supply it. For each request header on the listing, the developer portal has a checkbox labeled **Anthropic holds one shared value**. Selecting it lets you enter a single value that every organization uses. Leaving it unchecked means each person who adds the connector enters their own value.

The checkbox can't be selected on a listing with a URL pattern, where each customer enters a server URL that must match your regular expression. Despite the label, header values never come from Anthropic. They come only from you or from the people who add your connector.